# Worked example: reading a Claude Code self-hosted runner's `/healthz` body

The runner is the process that executes Claude Code cloud sessions on your hosts in a self-hosted environment, a public beta on Team and Enterprise plans. A request to `GET /healthz` on its health port returns JSON describing the current state:

```json
{
  "status": "ok",
  "runner_id": "ccrunner_...",
  "active_sessions": 2,
  "connected": true,
  "last_error": null,
  "last_poll_at": "2026-03-31T18:04:11.220Z",
  "last_poll_age_ms": 842
}
```

This runner reports two active sessions, and its last successful poll was 842 milliseconds ago. `connected` is `true` and `last_error` is `null`.

Suppose the next poll fails. That single failure flips `connected` to `false`, and `last_error` tells you why the poll failed. The following successful poll returns `connected` to `true`, so one `false` reading is no reason to restart the runner. Both fields need Claude Code v2.1.347 or later.

Keep in mind who can see `last_error`. It is readable by anyone able to reach the health port, and its text can contain host names as well as wording from a proxy or from the server.

Now suppose a new runner has never completed a poll. In that case `last_poll_at` and `last_poll_age_ms` are both `null`, and they stay `null` until the first success. An alert on poll age has no number to compare during that time, so also alert on the Prometheus metric `claude_code_self_hosted_runner_poll_errors_total`, which catches polls that fail from the start.